A fact-checker at a research shop has to confirm each figure in a company preview, and she does not want to hunt for where each one came from.

The `earnings-preview-single` skill, part of the S&P Global plugin in Anthropic's `anthropics/financial-services` repository, has a strictly enforced Hyperlink Rule. Every claim in the report, numeric and non-numeric, must be wrapped in an `<a href="#ref-N" class="data-ref">` link pointing to its Appendix entry. That covers metrics such as revenue, EPS, margins and price targets, as well as qualitative claims from transcripts or Kensho searches. Each unique claim gets a sequential reference ID: `ref-1`, `ref-2` and so on. The skill's example is:

```html
<a href="#ref-1" class="data-ref">$152.3B</a>
```

Writing `$152.3B` as plain text is not allowed. The links are styled subtly, in navy with no underline and a dotted underline on hover, so she can hover over a figure and click through to the Appendix.